**Why does my environment variable show a placeholder?**

*I stored an API key in a vault as an environment variable credential. Printing the variable in the sandbox gives something that isn't my key. Bug?*

That is the intended behavior. With an environment variable credential in a Claude Managed Agents (beta) vault, the secret stays outside the sandbox and code inside it sees only a placeholder.

Three things limit the credential: the hosts that the credential allows, its injection location, and the environment's allowed hosts. The placeholder hides the value from code, but it does not make the credential unusable. The agent can still use the credential on a host you allowed, so restrict the key's permissions at the service that issued it.